**Q: In the Claude Code ROI guide's reporting script, cost per token is total cost divided by output tokens only, right?**

No, the denominator includes both kinds. The script `fetch-claude-metrics.sh`, from the Claude Code ROI guide in `anthropics/claude-code-monitoring-guide`, divides total cost by the sum of input and output tokens and does the arithmetic with `bc -l`. The calculation happens inline, inside the JSON that the script passes to `claude -p`:

```bash
\"cost_per_token\": $(echo "$TOTAL_COST / ($INPUT_TOKENS + $OUTPUT_TOKENS)" | bc -l)
```

`TOTAL_COST`, `INPUT_TOKENS` and `OUTPUT_TOKENS` are shell variables that the script fills earlier by querying Prometheus. The result appears in the prompt as the `cost_per_token` field.